`--token-version` is the flag on the `setup` service in `docker-compose.yaml` that drives tunnel token rotation for MCP Tunnels (private beta). Increment it, for example from `--token-version=1` to the next number, and generate a fresh API token. Then re-run setup, reload the token and bring up cloudflared, Cloudflare's tunnel agent:

```shell
read -rs API_TOKEN && export API_TOKEN
docker compose run --rm setup
export TUNNEL_TOKEN=$(sudo cat tunnel-data/tunnel-token)
docker compose up -d cloudflared
```

Revoke the API token once the rotation completes.